**Q: I'm building a long-running agent workflow on Claude Fable 5. Do I have to write out every situation where it should stop and check with a human?**

No, a short checkpoint instruction does the job. A checkpoint is a moment where the model stops to get the user's input, and Claude Fable 5 follows instructions well enough that a general rule covers it:

```text
Pause for the user only when the work genuinely requires them: a destructive or irreversible action, a real scope change, or input that only they can provide. If you hit one of these, ask and end the turn, rather than ending on a promise.
```

The first sentence names three categories that justify stopping. The second tells Claude Fable 5 what to do on reaching one: put the question to the user and finish its turn there.